**What goes above and below the `---` in a sample subagent**

Three fields come before the separator in the sample subagent definitions Anthropic published: `name`, `description` (the job and when to use it) and `tools`. Everything after the `---` line is the role instructions the subagent works from.

```
name: technical-analyst
description: Analyze technical architecture, implementation approaches, and engineering decisions. Use for technical competitive analysis.
tools: Read, Bash, Grep
---
You are a technical architect analyzing competitor technology choices.
```

That excerpt comes from the subagent configuration step of the research agent example in the March 5, 2026 "Skills explained" guide, a step the guide restricts to Claude Code and the SDK.